Message Batches API traffic on Claude Platform is governed by its own rate limits, and all models share them. They include a requests per minute (RPM) limit to all API endpoints and a cap on how many batch requests can be in the processing queue at the same time. A batch request is one part of a Message Batch. Ramp limits, which cap how fast an organization's token usage on a model can grow, don't apply to the Message Batches API.